**Where did inference run for a request?**

To learn the geographic region in which a given call to the Claude API's beta Messages endpoint was inferred, look inside the billing and rate-limit `usage` object of the response. The region is reported per request, so each response describes its own call. The field that holds it is `usage.inference_geo`, which contains a string naming the region or is null.